**File path requirements at a glance**

File paths in a Plugins API upload (Claude Enterprise) must satisfy all of these conditions:

* Relative, with no `..`
* Only letters, digits, spaces, and `_ . - / ( ) ,`
* At most 472 characters and 12 levels; a wrapping top-level folder counts toward both, and the file name is one level
* File name of 255 characters or fewer

Paths must also be distinct beyond letter case, Unicode normalization, and trailing dots and spaces. `Read.md` and `read.md`, for instance, cannot both be uploaded.